A research nurse helping to draft a trial of a biologic finds ready-made sample paragraphs in her outline. One fits the study exactly, one nearly fits, and one describes something her team will never do. She wants to know what she may reuse.

The clinical trial protocol template in the clinical-trial-protocol skill, from Anthropic's anthropics/healthcare repository, calls these passages example text and shows them in [regular font]. Example text can be incorporated as written. It can also be modified to suit the study intervention (the template's term for the drug, biologic or device), the design and the conduct of the planned clinical trial. If it is not appropriate to the protocol, it should be deleted.

She keeps the first paragraph, tailors the second to the biologic, and deletes the third, filling in specifics wherever `<angle brackets>` appear.